An engineering lead wants self-hosted Claude Code sessions to work with the team's GitHub repositories. The quickest option is his own classic token, but he is an admin of the GitHub organization.

He should not save that token. The self-hosted Agent Proxy (public beta, needs Claude Tag) runs in the company's network and adds the saved credential to allowed requests for a host, and sessions can use whatever that credential can reach. For GitHub, the token should have no admin rights:

- A fine-grained token or a GitHub App token without administration permissions is the type to save.
- A classic token, if he saves one, should come from a bot account that isn't a repository, organization, or site admin.

His personal classic token fails the second test. A narrowly scoped, short-lived fine-grained or GitHub App token fits.